**Q: One-way vs two-way channel: what changes in the server setup?**

The `capabilities.tools` field. A two-way Claude Code channel, one that lets Claude send messages back through a reply tool, sets it to `{}` next to the channel capability. In TypeScript with the MCP SDK:

```ts
import { Server } from '@modelcontextprotocol/sdk/server/index.js'

const mcp = new Server(
  { name: 'your-channel', version: '0.0.1' },
  {
    capabilities: {
      experimental: { 'claude/channel': {} },
      tools: {},
    },
    instructions: 'Messages arrive as <channel source="your-channel" ...>. Reply with the reply tool.',
  },
)
```

For a one-way channel, which only forwards events such as alerts or webhooks into the session, leave `tools` out. Both kinds need `claude/channel`. The `tools` entry is the standard MCP tool capability and is always `{}`. Channels are in research preview.